**When Claude preselects sign-in settings for an MCP server**

While you add a custom connector, Claude may fill in the settings on its own after you enter the remote Model Context Protocol (MCP) server's URL. This happens if Claude can read the server's settings. Leave those choices in place, and change them only when the server's own documentation calls for something different. Claude flags the sign-in choice it selected this way with the word **Detected**.